While writing onboarding notes for a bookstore's recommendation chatbot, a developer annotates each API call with the Claude Platform terms that cover it. One call produces the short progress lines that shoppers see during reasoning, and the developer needs to know which requests that feature's data-handling terms attach to.

The lines are thinking titles, a beta feature, and the terms apply to the `/v1/messages` endpoint when a request uses `display: "titles"`. Such requests are eligible for zero data retention (ZDR), with restrictions for Covered Models, and are not HIPAA eligible. In Python SDK code, the call looks like this:

```python
client = anthropic.Anthropic()

with client.beta.messages.stream(
    model="claude-opus-5-6",
    max_tokens=16000,
    betas=["thinking-display-titles-2026-12-01"],
    thinking={"type": "adaptive", "display": "titles"},
    messages=[{"role": "user", "content": "Suggest five sea-voyage novels."}],
) as stream:
    for event in stream:
        if event.type == "thinking":
            print(event.thinking, end="", flush=True)
```

For a HIPAA-enabled organization, a request that sends this beta header returns a 400 error.